**The term "`exhausted` error"**

The term `exhausted` error, in Claude Managed Agents (beta), refers to a `session.error` event with the type `exhausted` in its `retry_status`. Java and PHP name that field `retryStatus`; C# and Go name it `RetryStatus`. In a session with async tools, the label alone doesn't say what happens to the thread's scripts. Many such errors are stops, and most stops leave scripts open. Some aren't stops and end the thread's scripts instead, such as one that occurs because the thread isn't allowed to run or to use its model.